The `adaptive` type of the `thinking` parameter in the Claude Messages API lets Claude determine whether to think on a given request. A streamed response, such as one from `claude-opus-5-6`, contains a thinking block only if Claude thought. The block's presence varies, but its position does not: a thinking block always streams before the text. Stream handlers should check the `type` in each `content_block_start` event instead of assuming that reasoning will arrive. In Python SDK syntax, the setting with a reasoning summary requested is:

```python
thinking={"type": "adaptive", "display": "summarized"}
```